**Q: We run three Claude Enterprise organizations and one engineer is in all of them. Will a single Admin API sign-out revoke all of their app authorizations, and do I need to look up three user IDs?**

One call isn't enough, but one ID is. The beta endpoint `POST /v1/organizations/users/{user_id}/sign_out` ends only the OAuth tokens issued for the organization whose key you use. To cover all three, send the request in each organization with that organization's own `write:members` key. The person's `id` is the same in every organization, so you can reuse it.

One category stays out of reach. OAuth tokens issued to the person's account, and not to any organization, keep working, and this request can't end them.